**One git dependency blocks a Claude Code plugin's package install**

Adding a dependency that comes from git, GitHub, a folder, a workspace, or a link costs a plugin its whole automatic install in Claude Code. All dependencies have to come from a registry, each fixed in the lockfile at an exact version. Lockfile download links must also be `https`, with one exception for links to the default npm registry of the user doing the installing. Both are limits that Claude Code places on the plugin dependency install.